Teachers who want state standards, the learning components and progressions beneath them, and high-quality curricula available in Claude get them through the Learning Commons connector. A US K-12 school or district that creates a Claude for Teachers organization receives this connector for its staff together with the K-12 teaching plugin. Neither costs anything, though connector availability is up to the organization's admins.